Before running a project's build to import components into a design system, Claude asks for permission, because the build has to run for the components to come in. The person also decides which components to include, choosing from a list of those Claude found in the repository. This is how components are handled by Sync from GitHub, part of Claude's design systems beta for Pro, Max, Ultra, Team and Enterprise plans (the Free plan isn't included).